**`bareElicitationCapability` (Claude Code MCP configuration field)**

`bareElicitationCapability` lets Claude Code connect to a Model Context Protocol (MCP) server on Java MCP SDK 0.11.0 through 0.17.0 that rejects Claude Code's elicitation capability, without upgrading that server. Add it to the server's entry in your MCP configuration:

```json
"bareElicitationCapability": true
```

Restart Claude Code, and `/mcp` shows the server as connected. The field requires Claude Code v2.1.281 or later and is accepted on stdio, `sse`, `http`, and `ws` entries. Remove it once you upgrade the server.